An adoption report for a Claude Enterprise organization might compare monthly active users with seat counts, note pending invites, and track daily and weekly active users too. It might also break down uptake of skills, connectors, classic projects and the new projects experience. The first group is called activity summaries and the second is project, skill, and connector usage, both provided by the Claude Enterprise Analytics API.